Each morning, a property-maintenance tool written in Go has Claude condense the repair problems that tenants reported overnight. Its developer wants the whole job to read as one tree, with the Claude work shown underneath the company's own step.

OpenTelemetry tracing in the Anthropic Go SDK gives that shape when the SDK call is made from inside one of the application's own spans, a span being one timed unit of work. The trace nests three levels deep: the application span is outermost, it contains the SDK span, and the SDK span contains the Claude API span.

```go
ctx, span := otel.Tracer("my-service").Start(ctx, "summarize_issues")
defer span.End()
// ... pass this ctx to the SDK call ...
```

The `ctx` that `Start` returns is the one to hand to the SDK call. Since OpenTelemetry for Go registers no propagator by default, the API span joins only after `otel.SetTextMapPropagator(propagation.TraceContext{})` has been called.